"Introduction and AI Fluency framework" is the opening module of the Claude Academy course AI Fluency for Builders. In it, learners build a reusable brief that hands AI their values, constraints and context. They also learn to tell the inner loop from the outer loop, and they map their current work to the 4Ds (Delegation, Description, Discernment and Diligence) to find their biggest opportunity.